The dashboards that a hospital scheduling team automates run on a tall, rotated monitor, and squeezing its captures into a standard wide frame stretches everything. Their engineer wants the biggest picture Claude will accept, with the proportions intact. Anthropic's computer use best practices article of May 13, 2026 supplies `compute_max_api_fit(native_w, native_h)`, which computes the largest resolution fitting the API limits while preserving aspect ratio. It derives a height as `sqrt(MAX_PIXELS / aspect)`, caps the longer edge at `MAX_LONG_EDGE`, and never returns more than the native width or height. The constants below are the Claude 4.6 family limits; Claude Opus 4.7 allows 2576 pixels and 3.75 megapixels.

```python
import math

MAX_LONG_EDGE = 1568
MAX_PIXELS = 1_150_000

def compute_max_api_fit(native_w: int, native_h: int) -> tuple[int, int]:
    aspect = native_w / native_h
    h_from_pixels = math.sqrt(MAX_PIXELS / aspect)
    w_from_pixels = h_from_pixels * aspect

    if native_w >= native_h:
        w = min(w_from_pixels, MAX_LONG_EDGE)
        h = w / aspect
    else:
        h = min(h_from_pixels, MAX_LONG_EDGE)
        w = h * aspect

    w = min(w, native_w)
    h = min(h, native_h)
    return int(w), int(h)
```